The `cma-server` Service exposes the self-hosted Claude Managed Agents server on Kubernetes, and that server speaks plain HTTP on port 8400. Requests from your applications carry the server API key. For that reason, a load balancer or ingress that terminates TLS has to be placed in front of the Service before any client outside the cluster connects. Verify the setup from outside:

```bash
curl -s https://<host>/cma-server/healthz
```

The expected response is `{"status":"ok"}`.